**Q: My instrument file has a numeric column with no unit listed, but I've worked with this assay for years and I know what the unit must be. I assume it's fine to fill it in when converting to the Allotrope Simple Model?**

No, not under the rule in the instrument-data-to-allotrope skill of Anthropic's Bio-Research plugin. Its field classification guide says to use only units that are explicitly present in the data being converted to the Allotrope Simple Model (ASM), and it says not to infer units from domain knowledge. When a value has no unit specified, you set its unit to `(unitless)`. An absorbance reading in the guide's own examples looks like this:

```json
"absorbance": {"value": 0.5, "unit": "(unitless)"}
```